**Comparison: three types of the Claude API's beta analytics cost endpoint**

Three similarly named types belong to the Claude API's beta organization analytics cost endpoint, `/v1/organizations/analytics/cost`. They share the prefix `BetaAnalyticsCost` but differ in kind and in content.

| Type | Kind | Content |
|---|---|---|
| `BetaAnalyticsCostGroup` | object | The dimension values one cost row is broken out by, including `cost_type` and `token_type` |
| `BetaAnalyticsCostMetrics` | object | The cost of one row |
| `BetaAnalyticsCostOrderBy` | one of three strings | `"amount"`, `"list_amount"` or `"time"` |

The first difference is one of shape. The group and the metrics are both objects. `BetaAnalyticsCostOrderBy` is not an object: it is a single value picked from a set of three strings.

The second difference separates the two objects from each other. Each is defined in terms of one cost row, but they carry different information about it. The dimension values that the row is split by live in `BetaAnalyticsCostGroup`, while the row's cost is what `BetaAnalyticsCostMetrics` represents.

A third distinction concerns the identifiers themselves. `cost_type` and `token_type` are dimensions that appear in the group, and neither one is a value of `BetaAnalyticsCostOrderBy`. In the other direction, `"amount"`, `"list_amount"` and `"time"` are the complete list of order-by values, whereas the group is described as "including" its two named dimensions, a wording that does not present them as the whole list.